**Our developers write code much faster with Claude now, but everything piles up waiting for review. Does Anthropic have training on fixing that?**

Yes. Claude Academy has a course called "The AI-native SDLC playbook" that targets this bottleneck. SDLC stands for software development lifecycle, which covers more than writing code: it also includes how an organization plans, reviews, tests, and deploys. The course is about bringing Claude into each stage of that lifecycle, so that reviews and approvals can keep up with AI-written code. Faster coding is the starting point, and the subject of the course is the process around it. It assumes that your organization already uses Claude Code and that you are able to change those surrounding processes.